Comparing your own request logs with the copy that Anthropic stores for a Safety Case, its investigation request in Enterprise Frontier Safeguards (beta), can reveal differences. Thinking blocks are gone, MCP server tokens are redacted, and a placeholder may stand in for a document or image. The prompt and Claude's answer follow the Messages API format under `request` and `response`, though the latter may be `null`. This readable but inexact copy, found through the case file's `object_key`, is a Transcript.